**Which model did a finished subagent begin with?**

Asking for a model in an `Agent` tool call, for example `"model": "sonnet"`, doesn't settle which one the subagent uses, because an override such as `availableModels` can apply. A Python Agent SDK application that wants the actual starting model should look at the finished result instead of the request. With Claude Code v2.1.174 or later, the output with `status` `"completed"` carries it under `resolvedModel`.

```python
{
    "status": "completed",
    # ...
    "resolvedModel": str | None,  # model the subagent started on
}
```